The crm-autopilot skill in Anthropic's small-business plugin tells Claude to draft the next touch for a quiet deal (one with no activity in 14 or more days, or still open past its close date) instead of just flagging it, because a flag creates work and a draft removes it. Each draft is grounded in the last exchange, what was promised and what was left open. The skill says a generic line such as "Following up on our conversation" converts poorly. Drafts follow the shared voice profile so they sound like the owner, and every one waits for approval.